**Retrying Create Bundle Domain (Claude Tag API, beta)**

Create Bundle Domain, the request that adds an allow or block entry (a Bundle Domain) to a Claude Tag Bundle, can be sent again after a timeout or a 5xx error. If the Bundle Domain was already stored, the repeated request returns 409.

```http
POST /v1/organizations/claude_tag/bundles/{bundle_id}/domains
```